Subscribers to a meeting-notes app get a monthly allowance of generated tokens. The metering code listens to Claude's streamed responses and adds each reported count to a running sum. Some users run out sooner than their activity suggests.

The addition is the bug. In a streamed Claude Messages API response, `message_delta` events report top-level changes to the final message, and a stream has one or more of them. The token counts in their `usage` field are cumulative: each figure is a total so far, not an increment since the previous event.

```sse
event: message_delta
data: {"type": "message_delta", "delta": {"stop_reason": "end_turn", "stop_sequence":null}, "usage": {"output_tokens": 15}}
```

This event says that the output total stands at 15 tokens. Summing across several such events counts the same tokens more than once. The meter should overwrite its stored value at each `message_delta` and charge the last one to the allowance.